`slack_workspace_id` and `slack_channel_id`, the List Slack Channels filters in the Claude Tag API (beta, Claude Enterprise organizations only), take Slack's own IDs and find a channel that is set up under them. An integration should therefore key its records by Slack's IDs instead of the API's `slch_` or `slws_` IDs. Removal followed by a new setup, or replacement of a channel's record, changes the API's ID and makes the old one return `404`. With the Slack IDs on file, the integration can look the channel up again.